**Q: We maintain our own desktop extension and ship updates to it. In the Compliance API, does each update count as an upload, or is there something more specific?**

A: There is a more specific type. A new version of an existing org-owned desktop extension is recorded as `desktop_extension_version_uploaded`. The broader type, `desktop_extension_uploaded`, records that a desktop extension was uploaded, and `desktop_extension_deleted` records that one was deleted. Each of those two covers both scopes: the action may have been taken globally by an admin, or scoped to one organization by an org owner. To follow your updates in the activity feed, filter on the version type:

```
GET /v1/compliance/activities?activity_types[]=desktop_extension_version_uploaded
```